An IT technician supports two sites. One runs Claude Code; the other uses Cowork, where staff ask how they are supposed to store labor and overhead figures with no way to configure their session.

The Claude for Manufacturing plugin offers two routes for commercial rates for this reason. In Claude Code, environment variables such as `MFG_LABOR_RATE` and `MFG_BURDEN_RATE` are the "encrypted/secret side of config"; they remain supported and take precedence over the plant profile route. In Cowork, a plugin can reach no environment variables and no protected per-organisation store. Without the profile route, in which `onboarding` step 10 records rates after the plant says yes, every Cowork quote would block on labor, burden and margin, and every morning report would leave downtime unpriced. The first site can use variables, and the Cowork site uses the profile.